**Q: I heard a fun detail that executives at TELUS who hadn't coded in ages started building Slack apps. Did that really come up?**

It did. Anthropic's customer story says senior leaders at TELUS who had not written code in decades were creating Slack applications that streamline daily operations, and that some of those apps even include dad jokes.

The detail illustrates a larger claim: that Claude turned TELUS's "everyone should be a builder" philosophy from aspiration into reality. Previously, team members with breakthrough ideas often faced technical barriers that needed months of support from development teams. With Claude, the story says, innovation happens in real time. Justin Watts of TELUS said this democratized access benefits customers through improved products and services.